**I'm curious what happens when the Mintlify plugin's built-in reference doesn't have the answer for something I ask Claude to do. Does it just get stuck?**

There is a fallback for that situation. The Mintlify plugin for Claude ships with built-in reference knowledge of Mintlify's components, navigation patterns and configuration settings, and it also includes a live documentation lookup. That lookup connects Claude to Mintlify's published docs so it can consult them in real time. The plugin's marketplace listing describes it as the resource for whenever the built-in knowledge is insufficient to complete a task, which makes it a second source behind the bundled reference.